**When Claude uses `web_fetch`, do I get the fetched output first and then pass it to the model in a second request?**

Normally you don't. `web_fetch` is a server tool in the Claude API, meaning that Anthropic runs it. When a turn calls only server tools, a server-side loop runs the operation and feeds the output back to the model before the response reaches your application. Claude has already seen the fetched content by the time you read the reply.

Two conditions limit this. It describes turns that call only server tools, with no client-executed tool alongside them. It also assumes that the loop finishes: the loop can stop before it completes, most often because it pauses.